Priya runs IT for a logistics firm. Her analysts attach shipment spreadsheets to a chat and want Claude's code to pull exchange rates from the company's internal rates service, but the code reaches nothing online.

In Chat in Claude Desktop on third-party (3P), code that Claude runs on attachments executes in the advanced file analysis sandbox, an isolated local VM. Its commands can reach the hosts in the `allowedEgressHosts` setting, so Priya adds the host of the rates service to that list. While the list is unset or empty, no host is allowed. The one exception is a command-line tool added by a plugin, which can reach the hosts its plugin declares.

Devices need Claude Desktop 2.42304.0 or later. By default, sandbox commands run without an approval prompt and can upload anything the sandbox can read to a listed host.